Servicing a claimed item from a self-hosted Claude Managed Agents queue in Python takes a working directory and five arguments. Three values come from the item (work ID, session ID, secret) and two from the environment (its ID and key):

```python
await client.beta.environments.work.worker(workdir="/workspace").handle_item(
    work_id=work.id,
    environment_id=environment_id,
    session_id=work.data.id,
    environment_key=environment_key,
    work_secret=work.secret,
)
```

This call does no polling of its own. The `work` object arrives from an asynchronous loop over the queue, written `async for work in client.beta.environments.work.poller(...)`, with the call above as its body.